Goran owns a small bakery and is trying a branding assistant that his niece started on her laptop. Four color palettes appear on screen, none of them matches his shopfront, and he assumes he must settle for the closest.

The app is Anthropic's AskUserQuestion HTML previews demo, a TypeScript project on the Claude Agent SDK, and it offers two ways to reply. When Claude asks something through the `AskUserQuestion` tool, each option shows up as a card. Goran can click a card to pick it, or he can type a free-text answer in the input below the cards.

His niece, reading the code, will notice what goes over the wire: the browser sends the label back to the server over WebSocket. The server passes the answer on to the SDK, and the run continues.